Why would Claude Code decline to update a plugin marketplace that you name explicitly? One cause is that the marketplace, a catalog of plugins available for installation, is read-only. The refusal comes from this command:

```shell
claude plugin marketplace update <name>
```

Claude Code applies read-only handling to marketplaces whose content an operator supplied in advance via `CLAUDE_CODE_PLUGIN_SEED_DIR`. Catalogs of this kind are known as seed-managed marketplaces, and the error message uses that term.